Lukka Prediction Markets Data MCP, a Claude marketplace connector, normalizes prediction market venues behind one interface. The venues include Kalshi and Polymarket. Because of this normalization, a question that is listed on two different platforms can be compared side by side through the connector.